Before a parent meeting, a secondary school teacher wants help deciding how to raise a student's slipping grades without sounding accusatory. She has no documents to process and no report to produce. She wonders whether she should set this up as a task for Claude to go off and complete.

Claude Chat fits better than Claude Cowork here. Chat is the choice for a one-off question, for having a thought partner while working through a problem, and for a task that is light on context, without a spread of files or sources. Her situation matches all three. She opens a conversation, explains the concern, reacts to Claude's suggestions and refines the wording as she goes. Cowork, where a user describes a goal and returns to a finished result, is meant for jobs with a clear deliverable that touch files or tools.